**Output limit for a failed Bash command in Claude Code**

The failure output limit in Claude Code's Bash tool allows roughly 10,000 characters of a failed command's output to reach Claude inline. Output longer than that is reduced to a head-and-tail excerpt of the same size. Claude gets no file path with the excerpt, unlike a valid result, where long output is saved to a file in the session directory. A command that exits 0 is valid; exit code 1 can count as valid only for a short list of commands such as `grep` and `diff`.